**The `order` parameter**

`order` sets the sort direction of `GET /v1/compliance/activities` in the Claude Compliance API, with `created_at` as the sort key. It accepts two values. `desc`, the default, lists the newest activities first. `asc` lists the oldest first and is meant for incremental sync. The pagination cursors `after_id` and `before_id` are interpreted relative to the direction you pick.

```
GET /v1/compliance/activities?order=asc
```